**I'd like to never touch a resumption token. Possible, and what's the catch?**

*Small team, long Claude outputs, no appetite for state handling.*

It's possible. For the Resumable Messages beta, the Anthropic SDK can resume paused turns for you. Pass its auto-resume helper when you create the client (in Python, `BetaAutoResumeMiddleware`) and set a limit on the resuming requests of each turn. For requests through the beta messages interface, the SDK hands you the output of all the requests as one response. The catch is cost: the API bills each request behind that response. A second catch is that the response can be unfinished if the turn reaches your limit or gets no token.